Batch API support in a workspace on Enterprise Frontier Safeguards (EFS), the beta Zero Data Retention (ZDR) offering for Claude, is partial. Some organizations can't use the Batch API there at all. Those that can face two limits. First, batches aren't eligible for ZDR, since Anthropic stores a batch's prompts and responses outside the customer's bucket for up to 29 days. Second, the customer's team can't review batch requests, because batches have no Transcript, the readable copy of a prompt and response. Sending each request individually through the Messages API is the alternative in either situation.